# Reading command output when a Claude Desktop SSH connection fails

Some SSH problems in Claude Desktop are diagnosed from what a command-line tool prints. This table covers output from `ssh`, the AWS CLI, and `sshd` (the OpenSSH server). A `ProxyCommand` is the command in `~/.ssh/config` that carries the connection. The names `build.example.com` and `devbox` stand for your own machine and Docker container.

| Output | Context | Action |
| - | - | - |
| Anything other than `OpenSSH_for_Windows_` with 9.4 or later | `ssh -V` in PowerShell on Windows | Add the **OpenSSH Client** optional feature and install pending Windows updates, or install Microsoft's newer OpenSSH build. Quit and reopen Desktop. If the same `ProxyJump`, Kerberos, or host key message comes back and someone else manages the computer, send them Desktop's logs. |
| `You must specify a region` or `Unable to locate credentials` | AWS CLI in a `ProxyCommand` on macOS or Linux | A shell that exports `AWS_SESSION_TOKEN`, `AWS_SECURITY_TOKEN`, or `AWS_CREDENTIAL_EXPIRATION` doesn't pass its AWS credentials, `AWS_REGION`, or `AWS_PROFILE` to the `ProxyCommand`. Add `--profile` to the `aws` command, naming a profile in `~/.aws/config` that sets a region and gets credentials with no input, such as through `credential_process`. |
| `Connection closed by UNKNOWN port 65535` | `ssh` to a container through a `ProxyCommand` | Run the `sshd` test below in the same terminal. |
| `Missing privilege separation directory: /run/sshd` | The `sshd` test | Create `/run/sshd` in the container. |
| `no hostkeys available` | The `sshd` test, when the container has host keys | Insert `-u root` after `exec` in both the test and the config entry. |

The `sshd` test:

```bash
ssh build.example.com docker exec devbox /usr/sbin/sshd -t
```